**Do the role's temporary credentials end up in Claude's sandbox?**

*With a Claude Tag AWS role connection, I assumed the session keys get handed to the sandbox so that any AWS tool can pick them up. Is that how it works?*

It works differently. Claude makes its AWS calls with `curl`, an AWS SDK, or the AWS CLI, the same way it does with an AWS SigV4 credential, the stored-key alternative. Agent Proxy signs each request at the network boundary using the role's temporary credentials, so the sandbox never holds them.

Don't count on every tool working, either. Some tools, such as Docker with Amazon ECR, don't work through the connection. Separately, if `sts.amazonaws.com` stays in **Allowed hosts** and the role may assume another role, the credentials AWS returns are readable in the sandbox.